**A config validator that rejects too much**

An aquarium's audio-guide app stores its Claude API tool definitions in config files and sends them to `claude-sonnet-5-5`. A home-made checker allows only four keys per tool: `name`, `description`, `input_schema` and `input_examples`. When a colleague adds `strict` to the exhibit lookup, the checker fails the build and flags the key as a typo.

The checker is too narrow. Any single tool definition in the `tools` parameter can carry optional properties, including `cache_control`, `strict`, `defer_loading` and `allowed_callers`. The fix is to add those four keys to the allowed list and consult the Tool definition properties reference for the full set, since these four are only part of it.

Client toolsets need a separate rule. A toolset, such as computer use or browser use, is one entry with no `name` that declares fixed member tools. It accepts `cache_control` and `allowed_callers` on the entry and sets `defer_loading` for each member.